A value from a settings document can end up in your OpenTelemetry collector's logs if the Claude for M365 add-in could not read that document, because the resulting diagnostic log record may quote it in the `reason` attribute. Apart from that case, the detail attributes on these warning and error records from Excel, PowerPoint, Word, and Outlook mostly contain fixed codes or counts, with short phrases from the add-in's own code in a few. The full group is `reason`, `outcome`, `kind`, `attempts`, `count`, and `cap`.